Amara is a data analyst who asks Claude Code to clean up scripts and explain results. She cares about the answer, yet she scrolls past a long record of the steps Claude took before she finds it. Her habit is to jump to the bottom and search upward for where the reply starts.

The `/focus` command in Claude Code gives her the view she wants. It shows just three things: her prompt, a one-line summary of the work, and the response. She types it in the session:

```
/focus
```

Amara might also come across the command while waiting. Claude Code 2.1.269 (September 11, 2026) added a spinner tip, one of the short hints shown with the spinner, that suggests `/focus` for exactly this reduced view.